Google Maps powers the maps and weather content that Claude displays. Any data sent to Google for this content is subject to Google's privacy policy. For organizations, maps are on by default on Claude Team plans, while Enterprise plans keep them off until an Owner or Primary Owner enables them in Organization settings > Capabilities.